**Q: Claude Code printed an error while I was in the middle of a task. Is there one place where I can look these messages up?**

Yes. The Claude Code error reference at code.claude.com/docs/en/errors lists the runtime errors that Claude Code displays, explains what each one means and tells you how to recover. It also covers what to check when Claude's responses seem off even though no error appeared.

Installation problems are handled elsewhere. If you got `command not found` when trying to start Claude Code, or a TLS failure during setup, use the "Troubleshoot installation and login" page instead. Messages that Claude Code shows once it is up and running belong in the error reference.